A three-person startup wants two pairs of eyes on its code, except when Claude's review comes back clean, where one person should do. Its CTO has been waving those cases through by hand. A Claude Approvals rule in `.claude/approvals.yml` expresses this with three keys.

`verdict` is a map that sets what Claude does and who has to approve. `override` is a list of other verdicts, each under a condition. `if` is a condition on the whole rule: it defaults to `true`, and the rule applies only while the condition is true.

```yaml
# under rules
  - purpose: "Two people, or one when Claude's review passes."
    paths: ["**"]
    verdict: { claude: comments, seats: 2 }
    override:
      - { if: "claude/code_review = pass", verdict: { claude: approves, seats: 1 } }
```

An override suits this case because the rule always applies and only its verdict changes. The author can count as one of the people.